# True or false: five claims about correcting an MCP tunnel domain or ID

Each claim concerns deploying a corrected value on a Claude Enterprise MCP tunnel (release 3.0.0 or later for a research preview tunnel). "Setup" is the tunnel's setup component, which can issue the server certificate.

**1. An install made with `kubectl apply` reruns setup.**
False. It always uses your own server certificate, and setup doesn't run with that option.

**2. With your own certificate, the first step is a domain check.**
True. Check the certificate against the correct domain and renew it for that domain if a check fails. Docker Compose users also compare each host's names, printed by `sudo openssl x509 -in data/tls.crt -noout -ext subjectAltName`.

**3. On Helm without Argo CD, the rerun for a setup-issued certificate uses the newest chart.**
False. It uses your recorded chart version and digest, and it runs immediately after you remove the stored domain:

```bash
helm upgrade mcp-tunnel \
  oci://us-docker.pkg.dev/anthropic-public-registry/charts/tunnel:<chart-version>@<chart-digest> \
  -n mcp-tunnel \
  -f values.yaml --set setup.force=true &&
  kubectl -n mcp-tunnel rollout status deployment/mcp-tunnel &&
  kubectl -n mcp-tunnel get pods -l app.kubernetes.io/component=gateway
```

**4. That upgrade always replaces the pods.**
False. After setup passes, wait until any rollout has ended and `kubectl -n mcp-tunnel get pods -l app.kubernetes.io/component=gateway` shows no `Terminating` pod. Then run `kubectl -n mcp-tunnel rollout restart deployment/mcp-tunnel`.

**5. On Docker Compose with a setup-issued certificate, a wrong value on one added host only still requires setup.**
False. Skip both the domain removal and setup. Fix `.env` on that host, store a connect token there for a new ID, and copy the first host's certificate to only that host, which applies the change.